# How to write a one-call-per-turn agentic loop in the Anthropic Python SDK

An agentic loop lets Claude request a tool, see its result and continue, for as many rounds as the task takes. These steps build the version that handles a single tool call in each response. They assume a `client`, a `tools` array, a `messages` list holding the user's request, and your own `run_tool` function that returns a dict.

1. Send the first request with `tool_choice={"type": "auto", "disable_parallel_tool_use": True}`. Repeat that setting on every later request too, because this loop picks out only one `tool_use` block per response. A loop that processes parallel calls leaves the setting out.
2. Repeat while `stop_reason` equals `"tool_use"`, the value that signals a tool request, and stop on any other value.
3. Build a `tool_result` block. Its `tool_use_id` is the `id` of the `tool_use` block being answered, and its `content` is the tool's dict converted to a JSON string with `json.dumps`.
4. Append two messages in this order: the assistant's `response.content`, then a user message that holds the result.
5. Call the API again with the updated `messages`, and pass `tools` once more.

```python
response = client.messages.create(
    model="claude-opus-5-6",
    max_tokens=1024,
    tools=tools,
    tool_choice={"type": "auto", "disable_parallel_tool_use": True},
    messages=messages,
)

while response.stop_reason == "tool_use":
    tool_use = next(block for block in response.content if block.type == "tool_use")
    result = run_tool(tool_use.name, tool_use.input)

    messages.append({"role": "assistant", "content": response.content})
    messages.append(
        {
            "role": "user",
            "content": [
                {
                    "type": "tool_result",
                    "tool_use_id": tool_use.id,
                    "content": json.dumps(result),
                }
            ],
        }
    )

    response = client.messages.create(
        model="claude-opus-5-6",
        max_tokens=1024,
        tools=tools,
        tool_choice={"type": "auto", "disable_parallel_tool_use": True},
        messages=messages,
    )
```